**Is `managed-agents-2026-04-01` just an API version number?**

*It has a date in it, so I assumed it was an ordinary version stamp for the standard Claude API. Why would one feature need its own?*

That string is a beta header, and it belongs to Claude Managed Agents. On Claude Platform, beta headers let you access experimental features and new model capabilities before they become part of the standard API. Managed Agents is at that stage: its agent configurations (reusable, versioned definitions of an agent's model, system prompt, tools, MCP servers and skills) are in beta on every model, and `managed-agents-2026-04-01` is the header they require. When a Claude Platform feature lists a required beta header, read it as a sign that the feature isn't yet in the standard API.